For a language-tutoring chat app, a Go developer wrote a helper that walks through each request, finds the final piece of content, and attaches a reuse marker to it. The helper needs fixing whenever the shape of the conversation changes.

Prompt caching on the Claude API can do that placement itself. In the Anthropic Go SDK, `MessageNewParams` has a top-level `CacheControl` field that automatically puts the cache marker on the last cacheable block of the request. It is an alternative to setting `CacheControl` on one particular block, such as a system text block.

```go
params := anthropic.MessageNewParams{
    Model:        "claude-opus-5-6",
    MaxTokens:    16000,
    CacheControl: anthropic.NewCacheControlEphemeralParam(),
    Messages:     history,
}
```

With the field set on the request, the tutoring app can delete its search helper. Setting `CacheControl` on a block remains the way to choose the exact position.